A grandmother says good morning to Claude, asks for a birthday poem and then wants to know how many grams are in an ounce. She has nothing to investigate in any of the replies. The discernment-nudge skill in Anthropic's anthropics/skills repository tells Claude to skip its nudge, a closing set of 2-3 follow-up questions, in all three cases. Creative writing (poems, stories, brainstorming, drafting copy) is exempt because the user is the judge of whether it's good and there is nothing to verify. Casual conversation, meaning greetings, small talk and opinion swapping, is exempt too. So are simple lookups such as unit conversions, definitions or "what year did X happen," where the answer is trivially checkable or not worth a reflection ritual.